**"Publish to org" for Owners and library managers**

"Publish to org" is the button that sends a skill or plugin to a Claude organization's library on Team and Enterprise plans. For the people who review submissions, meaning Owners and anyone whose role has Libraries set to "Can manage," the button bypasses review of their own items, and the item is published right away. One exception applies: on Enterprise plans with Skill and plugin security scanning turned on, publication waits until the item passes the scan.